**Q: I inherited an automation bot built for Claude Opus 4.1. It edits files, runs code and drives a desktop. Can its tool definitions stay as they are on Claude Fable 5.2?**

All three need updating. Code from Claude Opus 4.1 or earlier must move to the latest versions of the text editor, code execution and computer use tools.

For the text editor, the tool's name has to be `str_replace_based_edit_tool`. Also search the bot for `undo_edit` and delete whatever handles that command.

For computer use, be careful which version you land on. Claude Fable 5.2 returns a 400 error for `computer_20251124` everywhere except Amazon Bedrock. On the other platforms, declare `computer_toolset_20260801` and update the agent loop for the toolset.